Deep into a long session, a meal-planning assistant returns a response with no reply text for the cook. The developer had recently asked the API to stop after condensing history, and the display code assumed every response holds an answer.

This is expected behavior of threshold compaction, the beta Claude Messages API feature (header `compact-2026-01-12`) that summarizes older context at a token threshold. When the `compact_20260112` edit has `pause_after_compaction` enabled, the API generates the `compaction` block, which holds the summary, and returns a message whose stop reason is `compaction`. That block is the only content in the response.

The application should treat such a message as an intermediate step and send a follow-up request to get the actual answer. A summary blocked by safeguards also pauses, but with the stop reason `refusal`.